For a record of chats in the unified Claude experience, the tool to use is the Compliance API, which needs an Enterprise plan. OpenTelemetry events from Cowork monitoring, available on Team and Enterprise plans, don't fill that role, because some chats, including Incognito chats, send none. Chats that do send events can include content from the very first message, and the setting that picks that content is the organization's **Content capture** checkboxes.